A freelance developer, Anneliese, caps how many turns and how many dollars each Claude Code run may use for her client. When a run fails, she wants to tell the client whether her own cap stopped it or the final request broke.

`ResultError` in the Python Agent SDK (0.2.140 or later) separates the two. When the run hits a limit she set, such as `max_turns` or `max_budget_usd`, the exception has an `error_*` subtype such as `"error_max_turns"`. A failed final request looks different: its `subtype` is `"success"`, and the cause is in `terminal_reason`, for example `"api_error"` for an API error. A declined response is ruled out first through `data["stop_reason"]`.

```python
def explain(e: ResultError) -> str:
    if e.data.get("stop_reason") == "refusal":
        return "response declined"
    if e.terminal_reason == "api_error":
        return "final request failed"
    if e.subtype == "error_max_turns":
        return "turn limit reached"
    return "other failure"
```